# Tutorial: Changing the Identity and Reach of a Google Credential in Claude Tag with Python

A `gcp_service_account_key` credential lets Claude Tag exchange a Google Cloud service account's key for an access token and add the token to Claude's request. This tutorial uses the Python SDK and the Claude Tag API, a beta restricted to Claude Enterprise organizations.

## Build the required settings

Besides `type`, `auth` needs `key`, the secret JSON key file read in as a string, and `scope`, one or more OAuth scopes divided by spaces.

```python
from pathlib import Path
import anthropic

client = anthropic.Anthropic()

auth = {
    "type": "gcp_service_account_key",
    "key": Path("service-account-key.json").read_text(),
    "scope": "https://www.googleapis.com/auth/devstorage.read_only",
}
```

## Choose an identity

With `auth` as written, Claude acts as the service account. Adding `subject` switches the identity to a Google Workspace user:

```python
auth["subject"] = "analyst@example.com"
```

Skip this line unless a Google Workspace administrator has given the service account domain-wide delegation, because `subject` depends on it.

## Add the credential to a Bundle

```python
credential = client.beta.organization.claude_tag.bundles.credentials.create(
    "capp_011CZkZjLP1cWxj5EtMmdgbq",
    display_name="Cloud Storage reports",
    allowed_hosts=["storage.googleapis.com"],
    auth=auth,
)

print(credential.id)
```

The Bundle ID leads the call as a positional argument, and the rest are keyword arguments. Afterward, `credential.id` holds the ID of the new credential.

## Consider the reach

The required `allowed_hosts` list limits the credential to `storage.googleapis.com`. This call passes no `path_prefixes`, so the default applies and every path on that host gets the credential. To restrict it to particular paths, include the optional `path_prefixes` list of strings in the request.